**Continuing a conversation that is close to the context limit**

When an agent built on Claude has been working long enough that its conversation approaches the context window limit, it needs a way to go on without carrying the whole history. One approach condenses the window's contents into a faithful summary and starts again from that summary, so performance drops only minimally. This summarize-and-restart strategy, which Anthropic's API implements first-party, is called compaction.